A physician has just been invited by a drug sponsor to join a group that reviews safety data across its trials. Before accepting, he wants to know what the group's main job is and whether it makes the reporting decision itself. The group is a safety assessment committee, and the FDA Draft Guidance for Industry "Safety Assessment for IND Safety Reporting" describes its role in a passage quoted by the protocol template of the clinical-trial-protocol skill in Anthropic's anthropics/healthcare repository. Its primary role should be to review important safety information on a regular basis, with additional reviews as needed, and then make a recommendation to the sponsor. The recommendation helps the sponsor determine whether an event or group of events meets the criteria for Investigational New Drug (IND) safety reporting. The committee recommends, and the determination stays with the sponsor.